In Claude Code's earlier diff viewer (run `/diff` outside fullscreen rendering with `cc-plugin-diff` disabled in `/plugin`), some default keys change meaning by view. Down or J selects the next file in the file list but scrolls down a line in the detail view; that is `diff:nextFile`, and Up or K mirrors it as `diff:previousFile`. Escape leaves the detail view for the file list and otherwise closes the viewer, via `diff:dismiss`. Left and Right change the diff source through `diff:previousSource` and `diff:nextSource`. All belong to the `DiffDialog` context.